**Worked example: two organizations create their Enterprise Frontier Safeguards workspaces**

Consider two organizations on Claude Platform on AWS, both with access to Enterprise Frontier Safeguards (EFS), which is in beta. Organization A has a Legacy Zero Data Retention (ZDR) arrangement and Organization B does not. That difference reverses the order of bucket and workspace.

**Organization A: bucket first.** Its existing **Legacy ZDR** workspaces can't take the **Enterprise Frontier Safeguards** card, so a new workspace is needed. The cloud admin runs the setup file from the Claude Console, which creates the Amazon S3 bucket and a key and grants Anthropic access. The Organization Admin connects the bucket and confirms that it passes **Test setup**. Then the admin creates the workspace, selecting the card and picking the bucket under both storage settings.

A also wants its own key. It creates and registers one, and the Organization Admin attaches it on the workspace's Data retention page. A reviewed this step beforehand: a customer-managed key is the only optional part, attaching it is permanent, it disables some features, and it can permanently turn on Access Transparency, which records Anthropic personnel access to covered data.

**Organization B: workspace first.** Its admin creates the workspace on the Workspaces page and skips the card, which depends on a bucket that gets added afterward. B's developers send nothing to the workspace until the Organization Admin has turned on EFS.

**Both: reviewers.** Customer-owned storage requires Anthropic Human Review to be off, so each organization assigns its own people to review Safety Cases.